Mantic's listing in the Claude marketplace names six tools for drafting forecasting questions:

```
draft_questions
create_question_draft
get_question_draft
list_question_drafts
replace_question_draft
create_question_from_draft
```

Mantic can be added to Claude, and its tagline is "Explore judgemental forecasts". These six drafting tools sit alongside Mantic's other tools, which cover forecasts, scenarios, dashboards and search, in a list of 24 tools altogether.